**Cash and exchange rates at month end**

Customers of Luc's design-tool company pay in euros, pounds and dollars. As its accountant, he has two questions at each close: how cash moved, and how shifting exchange rates affected the picture. He wonders whether the ChartMogul plugin in the Claude marketplace reaches beyond subscriber counts into these topics.

Its tool list includes both. Three tools are named for cash flow, and two for currency:

```
cash_flow
cash_flow_analytics
cash_flow_summary
currency_fluctuation
currency_fluctuation_summary
```

Each group has a tool ending in `_summary`, while only the cash flow group has one ending in `_analytics`. ChartMogul says its MCP server, which supplies these tools, is built for finance teams among others and is used through natural language, so Luc would put his questions to Claude in ordinary sentences.